**Side effects of a Claude Code sign-out**

A host machine's saved plugin secrets get erased, and the host itself gets signed out, when someone signs out inside a container that mounts `.credentials.json`. VS Code users see a different effect: their open chats lose Remote Control at sign-out, and running `/remote-control` once signed back in restores it. Both behaviors date from Claude Code 2.1.348.